# Worked Example: A Subpoena Response with `/legal-response`

An in-house lawyer using Anthropic's Legal Productivity Plugin (GitHub repository anthropics/knowledge-work-plugins) needs a starting draft after a subpoena arrives. The plugin's skill for templated replies takes the inquiry type as its argument:

```
/legal-response subpoena
```

**The shape of the output.** The skill specifies a format that opens with the heading "Generated Response: [Inquiry Type]", where the placeholder is filled with the kind of inquiry, here a subpoena. To and Subject lines follow, then the response body, then a section titled "Escalation Check", and last a section titled "Follow-Up Actions".

**Reading the Escalation Check.** Escalation triggers are features of a matter that make a templated reply unsuitable. The skill's universal triggers include potential litigation or regulatory investigation, and an inquiry from a regulator, government agency or law enforcement. If any apply to this subpoena, the format calls for the flagged triggers to be listed with recommendations. If none apply, the same section confirms that no escalation triggers were detected.

**Deadlines.** The skill counts subpoenas among regulated responses, alongside data subject requests (DSRs), which are requests for access to, deletion of or correction of data. For these, Claude is told to always note the applicable deadline and regulatory requirements. More generally, it is told to track response deadlines and offer to set calendar reminders.

**The limit of the draft.** The skill warns that subpoena responses "almost always require individualized counsel review" and that templates are starting frameworks rather than final responses. It does not provide legal advice.